Fatima's company sells a writing assistant to individuals and also resells Claude access to a few partner companies. After registering a partner with Anthropic, she notices that it came back labeled the same way as her individual users, although her request never mentioned any label.

The label is `access_type` on the Claude API's beta Create User Profile endpoint (`POST /v1/user_profiles`). When a request leaves it out, the profile is created with the default, `"access_type": "application"`, which means the profile represents an individual end-user of the platform's product. That suits her writing-assistant users, so she can omit the field for them. For a company that her platform resells Claude access to, she has to state the other value:

```json
{
  "access_type": "passthrough",
  "name": "Partner Company"
}
```

For a `passthrough` profile, `name` holds that company's name.